**Briefing: URL Opening in Zoom's Virtual Agent Mobile Samples**

*Subject.* The virtual-agent skill of the partner-built Zoom plugin for Claude (anthropics/knowledge-work-plugins) validated Zoom's Android and iOS sample apps for Virtual Agent. Several of its findings concern how those samples open URLs.

*State of the code when checked.* Both samples had last been updated on the same day. The latest Android commit observed during validation was `faab2b6`, dated 2024-10-16, and its message references the `OpenUrl` deprecation. On iOS the latest observed commit was `dd31e95`, also dated 2024-10-16, with a message that references an update to the URL opening method. These are the commits seen at the time of validation.

*Confirmed pattern.* The samples apply a URL policy for the WebView, the component that shows web content inside a mobile app. That policy is split between in-app browsing and the system browser, and the validation lists it among the relevant patterns it confirmed.

*Caveat.* A legacy command contract still appears in the samples' documentation, even though the samples themselves mark it as deprecated:

```
{"cmd":"openURL","value":"..."}
```

The validation files this under contradictions and caveats, because the repositories describe the command and deprecate it at once.

*What a reader should carry away.* A developer who finds the `openURL` command in either sample is looking at the deprecated legacy form. The WebView split between in-app browsing and the system browser is the URL-related item that the validation counts as a confirmed pattern.